**Q: I heard Anthropic put a security briefing on its webinar calendar for late 2026. When was it set for, and who was it meant for?**

Anthropic's webinar "The State of Cybersecurity: What Frontier AI Changes for Security Leaders" was scheduled for Nov 5, 2026, from 9:00 to 9:30 AM PT, which makes it a 30-minute session. Anthropic described it as a briefing for CISOs (chief information security officers) and other security leaders. The announced subject had two parts: what attackers can now do with AI, and how to adjust a security program to keep up. The featured speakers listed for the session were Riggs Goodman and Brett Andrews, both from Applied AI at Anthropic.